**Q: I'm fairly new to front-end work and I'm adding the Zoom UI Toolkit to a React app. Is there a dependency problem that people often run into?**

Yes, a React version mismatch is common. The UI Toolkit preflight runbook in the partner-built Zoom plugin (anthropics/knowledge-work-plugins) raises it under "Confirm Framework Constraints," where it advises validating the peer dependencies of the package you installed. Peer dependencies are packages that a library expects your own project to supply, usually within a stated version range. In practice, look at what the installed toolkit package declares as peer dependencies and compare that with the React version in your app. The runbook places this check among those to run before deep debugging.